# How to delete a vault credential with curl on the Claude API

This procedure removes a credential from a vault through the Claude API at `api.anthropic.com`, using the beta endpoint `DELETE /v1/vaults/{vault_id}/credentials/{credential_id}`.

**Step 1: Set three shell variables.** Put the identifier of the vault in `VAULT_ID`, the identifier of the credential in `CREDENTIAL_ID`, and your API key in `ANTHROPIC_API_KEY`.

**Step 2: Send the request.**

```bash
curl https://api.anthropic.com/v1/vaults/$VAULT_ID/credentials/$CREDENTIAL_ID \
    -X DELETE \
    -H 'anthropic-version: 2026-10-21' \
    -H 'anthropic-beta: managed-agents-2026-04-01' \
    -H "Authorization: Bearer $ANTHROPIC_API_KEY"
```

The `-X DELETE` flag selects the HTTP method, and the API key travels as a bearer token in the `Authorization` header. The command pairs the beta header value `managed-agents-2026-04-01` with the API version `2026-10-21`. Those two dates differ, so copy each into its own header.

**Step 3: Read the response.** When the deletion succeeds, the status is HTTP 200 and the JSON body looks like this:

```json
{
  "id": "vcrd_011CZkZEMt8gZan2iYPQfSkw",
  "type": "vault_credential_deleted",
  "vault_credential_id": "vcrd_011CZkZEMt8gZan2iYPQfSkw"
}
```

**Step 4: Note which credential was removed.** The string in `vault_credential_id` is the unique ID of the deleted credential, and it has the form `vcrd_...`. Use that field when you log or display the result. The `id` field repeats the value but is deprecated.